Uploading a review response with a different KMS key makes it useless in an Enterprise Frontier Safeguards (EFS) bucket, since Anthropic cannot read it. Let the bucket's default encryption apply, and place the file under `review-responses/`. A user who can already read review files needs further grants in their own IAM policy before writing one: `kms:GenerateDataKey` and `kms:Decrypt` on the bucket's key, and `s3:PutObject` on `review-responses/*`.